A team lead has a finished branch for Anthropic's Computer Use Demo and wants a checklist so that nothing is missing when he asks for it to be merged.

The pull request process in the demo's CONTRIBUTING.md (anthropics/claude-quickstarts) has five steps, in this order:

1. Update documentation as needed.
2. Add tests for new functionality.
3. Ensure all checks pass.
4. Request review from maintainers.
5. Address review feedback.

Step three covers four checks: all tests pass, Ruff linting passes, type checking passes, and pre-commit hooks pass. Locally, he can run the tests and the linter with these commands:

```bash
pytest
ruff check .
```

Type checking in the project is done with Pyright. The request for review comes after the checks, and the lead's work continues past it, since responding to the maintainers' feedback is the final step.